A developer at a meal-delivery startup connects Claude Enterprise to a menu database through an MCP tunnel. She pasted the wrong ID but the right domain, so she expects to leave the saved domain alone.

When the tunnel's setup component issues the server certificate, she must remove the stored domain and run setup again, even if only the ID was wrong. The stored domain is `tunnel-domain` in the `mcp-tunnel` Secret on Helm, or `data/tunnel-domain` on the first Docker Compose host. This run needs no valid setup token unless she got one for the correct tunnel. Should setup fail, she corrects the setup error and repeats the command, or the sync with Argo CD.

On research preview tunnels (**Beta** badge, **Beta token**, or no **Connect tokens** section in claude.ai), the procedure holds only for release 3.0.0 or later.